**Troubleshooting: common surprises with the Anthropic Java SDK**

**No spans from Claude API calls reach my observability platform.** Check that the application registers an OpenTelemetry tracer provider. The SDK emits a span per request sent when a provider is registered. After that, check the setup that delivers spans to your platform.

**The API returns a property that the SDK doesn't document.** Call `_additionalProperties()`, the method for reading undocumented response properties. The SDK's types follow the documented API, and this method covers what lies outside it.

**I need to send a parameter that the builder has no method for.** Undocumented request parameters have three methods: `putAdditionalBodyProperty` for the body, `putAdditionalHeader` for headers and `putAdditionalQueryParam` for the query string.

**I expected a field of type `T` and found `JsonField<T>`.** This is intended. The wrapper can represent a missing value separately from an explicit null, it permits lazy validation of the response against its expected shape, and it is part of how the SDK allows undocumented functionality to be used.

**A minor upgrade broke my build.** The package generally follows SemVer, but a minor version may carry certain incompatible changes. One kind affects library internals that are technically public yet not meant or documented for external use. The other kind is a change judged unlikely to affect the vast majority of users. Look first at whether your code depends on such internals.

**My requests aren't using API version `2026-10-21`.** The Claude API version is tied to the SDK's major version: requests use the one that was current at that major release. Java SDK 3.0.0 is the earliest release on `2026-10-21`, so an application on an older major version must upgrade to the new major version.